**A missing classifier answer: override versus a rule's own `if`**

Where a Claude Approvals rule reads its classifier determines what a missing answer does. Suppose the run ends as `error` or `incomplete`. If the comparison sits in an override, the rule keeps its own `verdict`. If the comparison sits in the rule's own `if`, the outcome is a failed **Claude Approvals** check on the pull request, titled **A classifier had no result**. This holds for Claude Approvals in its public beta for Team and Enterprise organizations.